# Decision Guide: Can You Use Claude Duet?

Claude Duet is a proactive agent from Anthropic, meaning that it doesn't wait for a request. It checks connected tools, email and calendar among them, and takes on tasks without being asked. The questions below apply the access terms that Anthropic announced on December 10, 2026.

**1. Do you need to join a waitlist?**
No. Anthropic's announcement that day took Claude Duet out of research preview, with no waitlist.

**2. Which plan do you have?**
Four plans include Claude Duet: Pro, Max, Ultra, and Team. It is available to all subscribers on those plans, subject to the regional exception in the next question.

**3. Where are you?**
The EEA (European Economic Area), the UK, and Switzerland are excluded. Anthropic said on December 10, 2026 that it was working to add support there.

**4. Which platform will you use?**
Claude Duet is available on iOS, Android, Mac, and the web.

**5. If you are on a Team plan, what has your owner chosen?**
The announcement set December 17, 2026 as the day Claude Duet turns on for Team plans. Team owners have two other options: turning it on sooner, or keeping it off.

## Two cases

- A Max subscriber in Switzerland has an eligible plan but is in an excluded region, so Claude Duet was not available to that person as of the announcement.
- A Team member outside the excluded regions depends on the owner's choice. If the owner keeps Claude Duet off, the December 17, 2026 date does not turn it on.